**How fast does disabling my key cut off Anthropic?**

*If I disable our key in the cloud key service, is access gone that second?*

Allow about an hour. Under customer-managed encryption keys (CMEK), you hold a key in AWS KMS, Google Cloud KMS, or Azure Key Vault, and Anthropic uses it to encrypt certain Claude data at rest. Once you disable that key, Anthropic loses the ability to decrypt the protected data within about an hour. Plan around that window instead of treating the cutoff as instant. The effect applies to the data your key protects, which is data written after the key took effect.